**Claude Code Q&A: the @-mention file truncation limit**

*When I @-mention a long file in Claude Code, I remember it only taking in the first hundred lines or so. Was that ever raised?*

Yes, in version 1.0.53. An @-mention is the way you point Claude Code, Anthropic's agentic coding tool for the terminal, at a file by typing `@` followed by its path. Before that release, a file referenced this way was truncated at 100 lines. The 1.0.53 release updated the truncation point to 2000 lines, twenty times the earlier figure. Your memory of a hundred-line cutoff therefore fits the versions that came before 1.0.53.